Students in a robotics club use a coding agent on Claude Opus 5 that can hand work to helper agents, called subagents. Their mentor notices it starts three helpers to rename a variable and another to inspect its own edit. She needs wording for the system prompt.

Claude Opus 5 delegates more readily than prior models, and delegating small tasks multiplies cost and time. This instruction spells out when delegation is warranted:

```text
Delegate to a subagent only for large tasks that are genuinely independent and parallelizable, such as a wide multi-file investigation. Do not delegate work you can finish yourself in a handful of tool calls, and do not use subagents to verify or double-check your own work. If one subagent can complete the task, use one rather than several, and keep spawn counts low.
```

Under it, the rename stays with the main agent and self-checking helpers are ruled out, while a search across the whole robot codebase still qualifies for delegation.